**Memory versions are immutable, so I figure whatever text landed in an old snapshot stays there for good. Is there any way to blank one out?**

There is: RedactMemoryVersion. Claude Managed Agents (beta) records each mutation of a memory store's documents as a `memver_...` snapshot, and this endpoint clears the data from one of them:

```
POST /v1/memory_stores/{memory_store_id}/memory_versions/{version_id}/redact
anthropic-beta: agent-memory-2026-07-22
```

Four fields are cleared: `content`, `content_sha256`, `content_size_bytes` and `path`. The actor and the timestamps are preserved, so the history still shows who made the change and when, though no longer the text, its hash, its size or its location. Redaction also still works after the memory store has been archived.